The "Test setup" step for an Enterprise Frontier Safeguards (EFS) bucket belongs to the company that offers Claude whenever the Amazon S3 bucket is held by one of its customers. That company also registers the bucket. The customer's part comes before and after the Terraform apply. Beforehand, the customer sends the company three details: the AWS account ID, the bucket name and the AWS region. Afterwards, the customer reports that the apply is done so the company can run the test. The customer does not press the button.